Clerks at a county records office ask for Claude Desktop. Their organization owner turns it on in Claude for Government under **Settings > Config**, saves, and tells everyone to try it. Nobody gets access.

**Claude Desktop** on the Config page is a product switch, the kind of setting that turns a whole product on or off. Once an administrator turns the product off at any level that applies to a person, turning it on at a lower level has no effect. Here the tenant administrator had saved it as off, and the tenant sits above the organization in the chain of levels.

The owner can expand the setting to see its chain view, which shows the value in effect and where it came from. The off has to be dealt with at the tenant level before the organization's on matters.